On the morning of December 21, 2026, a novelist on Claude Max sees her weekly usage bar at roughly two-thirds full. She expects it to drop to empty at 11am PT, and it doesn't.

The Holiday 2026 usage promotion changes the rate of counting, not the starting point. Limits don't reset automatically when the offer begins. What she has already used stays on the bar, and from there the bar fills half as fast, because usage counts half as much toward both the five-hour limit and the weekly limit. Someone already at a limit waits for it to reset as usual, or uses the promotion's one limit reset if their plan has it. Verified Ultra accounts have no five-hour limit, so for them the offer applies to the weekly limit.